**Can someone paste a working curl command for removing an external key config on api.anthropic.com? I'm unsure how to pass my API key.**

Pass the API key as a Bearer token in the `Authorization` header. This calls the Claude API's Delete External Key endpoint:

```bash
curl https://api.anthropic.com/v1/organizations/external_keys/$EXTERNAL_KEY_ID \
    -X DELETE \
    -H 'anthropic-version: 2026-10-21' \
    -H "Authorization: Bearer $ANTHROPIC_API_KEY"
```

Set `EXTERNAL_KEY_ID` to the ID of the External Key and `ANTHROPIC_API_KEY` to your API key before running it. The `anthropic-version` header is optional for this endpoint. Expect a rejection if any workspace still references the config. On success, the response has `type` set to `"external_key_deleted"`.